**`workflows`, `subagents` and `advisor` at a glance**

`workflows`, `subagents` and `advisor` are independent settings in a `multiagent` block of type `multiagent_20261001` in Claude Managed Agents (beta).

| Setting | Turns on | Agents | Default |
| --- | --- | --- | --- |
| `workflows` | Dynamic workflows | Up to 20 in `workflows.predefined_agents` | Enabled |
| `subagents` | Delegation to listed agents and to agents the agent defines itself | Up to 20 in `subagents.predefined_agents` | Enabled |
| `advisor` | An advisor model | None; set `model` | Disabled |

Neither this type nor advisor models are available on Amazon Bedrock.